For the words "above our threshold" to resolve to the finance team's own materiality number each month, Claude Cowork needs that value stored somewhere that stays with the work. Recurring values of this kind go in project instructions. The slide template and the CFO's preferred phrasing stay attached too, once the user takes the board-prep folder and creates a Cowork project from it.